**How the model signals that it is idle while a tool runs**

Sometimes a tool call takes a while, and the model cannot make further progress until the outcome is known. The Claude beta Messages API (`POST /v1/messages`) has a dedicated tool for that situation, which the model calls when it has nothing left to do before a running call produces its result. That tool is the wait tool, `BetaWaitTool20261101`. A request offers it through an entry in `tools` whose `type` is `"wait_20261101"` and whose `name` is `"wait"`:

```json
{"tools": [{"type": "wait_20261101", "name": "wait"}]}
```